**`scratchpad_dir` in Claude Code hook input**

`scratchpad_dir` is a field in the JSON that Claude Code sends to hooks, the handlers it runs automatically at lifecycle events. It holds the path to the session's scratchpad directory, the place where Claude keeps temporary working files. The field requires Claude Code v2.1.257 or later. It is absent when the session has no scratchpad, and also when the temp directory is unavailable.

```json
{ "scratchpad_dir": "/tmp/claude-1000/.../scratchpad" }
```